# Design note: network layout for a self-hosted Agent Proxy

**Context.** The self-hosted Agent Proxy (public beta, needs Claude Tag) runs on a machine or Kubernetes pod of its own, separate from every runner in a Claude Code self-hosted environment. Runners host the sessions, and each runner's egress rule sets what its sessions can reach.

**Runner side.** The egress rule should be limited to the proxy. The proxy itself can't stop a session from calling the Anthropic API directly if the rule permits that route, and it can't stop a session from reading the secret that its runner starts with. Both paths need a plan. The rule has a cost as well: programs that connect without the proxy are blocked, including database clients and tools that ignore the session's proxy settings. Any tool with its own trust store must have the proxy's CAs added, since the proxy decrypts HTTPS.

**Proxy side.** A corporate egress proxy doesn't carry everything. Setting `HTTPS_PROXY` has no effect on forwarded session traffic or on OAuth 2.0 token requests. The Agent Proxy's machine therefore needs a direct route to the destinations of those requests, and the Anthropic API is one of them.

**Addressing.** On an IPv6-only network, IPv4-only hosts that the network reaches through NAT64 are out of the proxy's reach. Compare the hosts your sessions call against this limit before choosing where the proxy runs.

**Rollout order.** Update every runner in the environment first, and issue the Agent Proxy key afterward. Once the key exists, sessions on an outdated Claude Code can fail, and that includes sessions on runners that never use the proxy.